**Q: Reconciling item open 75 days. Per Anthropic's finance plugin, is that write-off territory?**

Not yet. The reconciliation skill in Anthropic's finance plugin classes an item aged 61-90 days as "Overdue". The action for an Overdue item is to escalate it by notifying a supervisor and documenting the investigation. A possible write-off appears only in the last bucket of the aging analysis: at 90+ days the item is "Stale" and is escalated to management, because a write-off or adjustment may be needed. Even then the skill calls the write-off or adjustment potential, so reaching that age does not make it automatic. For a 75-day item, tell your supervisor and record what you have found so far.